**Q: User messages have timestamps, but I've always had to stamp assistant messages myself when they arrive. Is that still necessary with the Claude Agent SDK for TypeScript?**

Only as a fallback. Version 0.3.211 of the TypeScript SDK added `SDKAssistantMessage.timestamp` to the live stream. It is an ISO-8601 value and matches the field on `SDKUserMessage`. Older emitters omit it, however, so consumers should fall back to the time they received the message:

```ts
function stampOf(msg: SDKAssistantMessage, receivedAt: string) {
  return msg.timestamp ?? receivedAt;
}
```

Keep recording your own receive time, and prefer the SDK's `timestamp` whenever it is present.